A developer at an asset manager supports two groups. One uses Claude inside an open Excel workbook, and the other wants a finished file generated separately. He needs to know how formulas get written in each case.

The comps-analysis skill in Anthropic's anthropics/financial-services repository, which builds comparable company analyses, covers both environments. Inside Excel as an Office Add-in, Claude is told to use Office JS directly through `Excel.run(async (context) => {...})`, to style cells with `range.format.*`, and to write formulas through `range.formulas` rather than `range.values`:

```js
range.formulas = [["=E7/C7"]]
```

No separate recalc step is needed there, because Excel handles it natively. For a standalone .xlsx file, Claude should use Python with openpyxl and write a formula string:

```python
cell.value = "=E7/C7"
```

The skill says the principles are the same either way and only the API calls are translated.